**Post-incident review: a lost response during a batch of denials**

*Background.* A Claude Enterprise organization runs a Python SDK script against the Spend Limits API, using an Enterprise Admin API key with the `write:spend_limits` scope. The script resolves spend limit increase requests, which members create by clicking **Request more usage** in claude.ai.

*What happened.* The network dropped after the script sent a denial, so it never saw the response. On restart it sent the denial again for two requests.

```python
client = anthropic.Anthropic()

increase_request = client.beta.organization.spend_limits.increase_requests.deny(
    "slir_01AbCdEfGhIjKlMnOpQrSt", suppress_notification=True
)
print(increase_request.id, increase_request.status)
```

The first request was already `denied`. `POST /v1/organizations/spend_limit_increase_requests/{id}/deny` is idempotent on that status, so it answered with HTTP 200 and the existing resource. The second denial was rejected, because an admin had approved that request in the meantime. The endpoint refuses to deny an `approved` request so that automation can separate a retry from a conflicting decision.

*Impact.* The admin's approval had done two things in a single call: it wrote a per-user spend limit for the requester at the supplied `amount`, and it moved the request to `approved`. The approval also required `write:spend_limits`, and it looked like this:

```python
client.beta.organization.spend_limits.increase_requests.approve(
    "slir_...", amount="75000", suppress_notification=True
)
```

Both calls passed `suppress_notification=True`, which stops the email that Anthropic sends the member by default, because the team's own system notifies members of decisions.

*Actions.* The script now repeats a denial whenever the outcome is unknown, and it sends any rejected denial to a person for review.